**Which beta flag do I need for file uploads in Rust?**

*I want to upload PDFs to Claude from my Rust service. I assumed the Files API sits behind a beta header. Which value do I set, and where does it go in the Anthropic Rust SDK?*

You don't set one. In the Anthropic Rust SDK, the Files API is reached through `client.files()`, and no beta header is needed. The Files API lets you upload a file and then refer to it by ID in your messages to Claude. Every file operation hangs off that one accessor:

```rust
use anthropic::Upload;

let upload = Upload::from_path("report.pdf").await?.content_type("application/pdf");
let file = client.files().upload(upload).await?;
```

If you were planning extra header configuration for this feature, you can drop it.